To send Claude the most detailed screenshot the computer use API accepts without distorting its shape, a harness must satisfy three constraints. The total pixel budget `MAX_PIXELS` sets a height of `sqrt(MAX_PIXELS / aspect)`, where `aspect` is native width divided by native height. The longer edge stays at or under `MAX_LONG_EDGE`, and neither dimension grows past the native size. Anthropic's computer and browser use best practices article (May 13, 2026) implements this in `compute_max_api_fit(native_w, native_h)`. For a landscape screen (`native_w >= native_h`) the key lines are:

```python
aspect = native_w / native_h
h_from_pixels = math.sqrt(MAX_PIXELS / aspect)
w_from_pixels = h_from_pixels * aspect
w = min(w_from_pixels, MAX_LONG_EDGE)
h = w / aspect
w = min(w, native_w)
h = min(h, native_h)
```